`items.multiagent` is the multiagent orchestration configuration of each agent returned by `anthropic_beta_agents`, a data source in the Anthropic Terraform provider (public beta) that lists Claude Managed Agents agents. It has two nested read-only attributes, `coordinator` and `multiagent_20261001`. The whole attribute is null when the agent is single-threaded.

```hcl
data "anthropic_beta_agents" "all" {}

output "first_multiagent" {
  value = data.anthropic_beta_agents.all.items[0].multiagent
}
```